Ingrid set up a managed connector for her support team so that everything would ask for approval except one harmless lookup tool. Agents told her that the lookup still asked every single time. She runs Claude Desktop as a third-party (3P) deployment.

Her rules live in `toolPolicy` inside `managedMcpServers`: a wildcard, `"*"`, set to `ask`, and the lookup tool set to `allow` by its exact name. Claude Desktop v18.57950.1 (2026-12-08) changed how that combination works. In Chat and Cowork, a tool set to `allow` by its exact name no longer asks at every call when a wildcard such as `"*"` is set to `ask`. Her existing rules therefore do what she intended on that version. The change did not extend to Code, where Claude Code's usual approval still applies.